**How to Set Up and Use a Custom Asana AI Teammate**

Asana AI Teammates are AI agents that work as members of a team in Asana. The steps below follow the description given by Arnab Bose, Asana's Chief Product Officer, who said a custom Teammate needs no engineering resources or technical expertise.

1. **Describe the role.** Bose's examples were a compliance team's Teammate that reviews submissions against regulatory checklists and an HR team's Teammate that triages employee requests.
2. **Give it instructions.**
3. **Point it at the right projects.** The Teammate has an Asana account of its own and works under the project structure, permissions and workflows that the team already has.
4. **Start it working.** There are three ways: assign it a task, @mention it in a comment, or trigger it through a workflow rule.
5. **Adjust its autonomy.** Teams can change how much autonomy a Teammate has according to the stakes involved.

**What to expect once it runs**

Asana's Campaign Brief Writer shows the pattern. A marketer creates a request stating the objective and target audience. The Teammate picks up the request, pulls relevant context and drafts a structured brief for the team to review. Bose said work that used to take days of back-and-forth becomes a fifteen-minute review cycle.

**Where people stay involved**

Asana's principle, as Bose put it, is that AI Teammates "should be autonomous on execution, but humans own the decisions." Drafting a brief, triaging requests and flagging compliance gaps count as execution, which the Teammate handles alone. When a judgment call arises, the Teammate brings the decision to a human along with the context that person needs.